"It reads like anyone's brand," Amara's director said of the latest drafts. Amara, a marketer at an outdoor gear retailer, has been pasting the style guide into Claude at the start of each chat and describing the audience from memory.

Customizing Claude's Marketing plugin puts that knowledge into the skills themselves. The plugin is Anthropic's pre-built package of marketing skills and connectors, and its skills are generic until rewritten. Amara selects it, chooses Edit with Claude from its menu, and supplies three inputs. She connects the CMS and analytics. She shares audience segments, the channel mix, and the style guide. She references brand guidelines and past campaigns that performed.

After she saves the plugin, `/campaign-plan` builds briefs for her audiences and channels, and `/draft-content` writes in the team's voice for its formats.